**Time filters on List Review Notices**

List Review Notices (`GET /v1/compliance/review/notices`, in the Claude API's beta Compliance API) has four optional date-time query parameters that filter on `created_at`, the time Anthropic sent a notice:

- `created_at[gt]` returns only notices after the time.
- `created_at[gte]` returns notices at or after the time, plus slightly older notices so that a poll misses none.
- `created_at[lt]` returns only notices before the time.
- `created_at[lte]` returns only notices at or before the time.